A2UI and AG-UI are protocols external to the Model Context Protocol (MCP), and making MCP Apps interoperate with protocols such as these is part of the extension's agenda. The same line of work handles support for varied content types and approaches like generative UI. A contributor interested in any of these topics would bring them to the MCP Apps Working Group, whose scope lists them as Content Types and Rendering Targets.